Two proposals sit in a design review at a solar installer. Both aim to let reviewers read what staff asked Claude and what it answered: one stands up a logging pipeline, the other queries Anthropic directly.

Anthropic recommends the Compliance API for retrieving session content. A Claude Enterprise organization pulls transcripts over HTTPS from `/v1/compliance/apps/sessions/local` and `/v1/compliance/apps/sessions/remote`, using its existing Compliance Access Key with the `read:compliance_user_data` scope, and Anthropic hosts the infrastructure.

The alternatives are based on OpenTelemetry and are available for Cowork and Claude Code: Cowork's OpenTelemetry logging and Claude Code monitoring. They push data to an OTLP collector, so an admin configures an OTLP endpoint and content-capture settings, and the company runs the collector and storage. Prompts and responses arrive subject to those settings, and tool inputs arrive as truncated summaries.